Lucas makes a small Claude Code mod that shows hints, and he wants it to stay quiet for people who have switched spinner tips off. Only one value matters to him.

With Claude Code v2.1.304 or later, `$.settings.read` in the mods API (the `$` argument of a hook) takes a `key` argument:

```javascript
const effective = await $.settings.read({ key: 'spinnerTipsEnabled' })
const mine = await $.settings.read({ key: 'spinnerTipsEnabled', source: 'user' })
```

The first call resolves to the key's value in the merged settings. The second reads it from the `user` source alone. Either one gives `undefined` when the key isn't set there, so Lucas treats "not set" as its own case.

`key` must be the exact name of one top-level key. A dotted path into a nested object isn't supported. For something inside `permissions`, he reads `permissions` and looks within the value.